`**options` in the constructor of a Python browser driver collects toolset options, such as `url_policy`, and passes them up to `BetaAbstractBrowserToolset20260801`, the beta base class of Claude's browser toolset. The subclass keeps only `backend`, your wrapper around a browser automation library. A caller can then write `MyBrowser(backend, url_policy=url_policy)`. The TypeScript SDK counterpart spreads an `options` object into `super()` next to the `browserState` function.

```python
def __init__(self, backend, **options):
    super().__init__(**options)
    self.backend = backend
```